`ant beta:sessions connect` and the `?event={event_id}` URL suffix are two shortcuts into a Claude Managed Agents (beta) session. The command belongs to the `ant` CLI and can either open the Claude Console session viewer or follow the session in your terminal.

```
ant beta:sessions connect
```

The suffix is appended to a session URL and opens the session at the event whose ID you supply. The Console viewer is limited to Developers and Admins.